**Most tasks in my Claude API workload finish fine, but a few take far longer. Do the usual speedups fix those too?**

Don't count on it. The typical wait and the slow tail (the small share of tasks that take longest) respond to different levers, so a change aimed at the ordinary case may be the wrong one for your complaint. Begin by finding out why the slow tasks are slow. Roll up your per-call timestamps and `usage` objects per task and look at the outliers specifically. Then read the request-building code and agent loop to see how many calls a task makes and what happens between them. Choose a change only after you have a cause.